**Anthropic SDK for Rust**

The Anthropic SDK for Rust gives Rust applications access to the Claude API. It is distributed on crates.io, the Rust package registry, under the crate name `anthropic`. Anthropic develops and maintains the crate as of version 0.1.0; releases numbered 0.0.9 and below were a community-built SDK with a different API. The SDK is in public beta, so breaking changes may occur as development continues.